**Fallback messages in live sections**

A fallback message is text in a live section of a Claude Code artifact that names the MCP connector the section needs. Artifacts are web pages published to claude.ai, and live sections are the parts that connector calls fill. When you plan to share a connector-backed artifact, ask Claude to include such a message in every live section. A viewer who is missing the connection then sees what to connect instead of an empty section. Connector calls are available on Pro, Max, Ultra, Team, and Enterprise plans and need Claude Code v2.1.209 or later.